Ravi, a backend developer at a grocery delivery startup, asks Claude to describe label photos in prose and then digs the numbers out with regular expressions. The patterns break whenever the wording shifts.

With the Claude API he can skip the prose by using tool use together with vision. The Claude Cookbook's vision-with-tools recipe (Python, model `claude-opus-5-5`) follows three steps. First, define a custom tool whose `input_schema` lists the fields he wants. Second, send the image and a text prompt in a message and pass the tool in the request's `tools` list. Third, find the `tool_use` content block, which is Claude's request to call the tool, and read its `input`, a JSON object holding the extracted values.

```python
response = client.messages.create(
    model="claude-opus-5-5", max_tokens=4096, messages=message_list, tools=[nutrition_tool]
)
block = next((b for b in response.content if b.type == "tool_use"), response.content[-1])
if block.type == "tool_use":
    print(block.input)
```

Here `message_list` holds the image and prompt, and `nutrition_tool` is the tool definition.